**Q: What does a run of `/law-student:customize` look like, start to finish?**

The skill, part of the law-student plugin in Anthropic's claude-for-legal repository, lays out five steps for Claude. First it reads the plugin's config, where the study profile lives. Second, it shows the "customizable map", a grouped list of what is in the profile with a one-line summary of each current value. Third, it asks: "What would you like to adjust? Pick a section, or describe the change in your own words." The fourth step is making the change. Last comes the close: "Done. Your next output will reflect the change. Anything else? You can run `/law-student:customize` anytime."